**Retrospective: a cost change on a Claude API agent that nobody could explain**

**What happened.** A team maintaining a ticket-labeling agent on the Claude API shipped two changes in one release. They turned on prompt caching and they lowered the effort level. Spend fell, and reviewers also began rejecting more labels. One engineer proposed reverting the whole release.

**Why the discussion stalled.** The two changes belong to different kinds of lever, and the release had blended them. Prompt caching is a free win, meaning that it cuts spend without touching quality, and Anthropic's cost and intelligence guide ranks it as the largest of those. Effort is a tradeoff: within a single model, it gives up intelligence in exchange for lower latency and lower cost. With one combined measurement, the team could not say how much of the saving came from each change.

**What the team did.** They restored the earlier effort level, kept caching on, and measured again. To confirm that the cache was working as intended, they used the prompt caching documentation (platform.claude.com/docs/en/build-with-claude/prompt-caching), which covers setup, cache lifetimes and diagnostics. Lower effort became a separate experiment, judged on label quality as well as speed and spend.

**What changes next time.** The team adopted the method of Anthropic's cost optimization cookbook for the Claude API (platform.claude.com/cookbook/cost-optimization-cost-optimization). That runnable notebook takes a working agent and adds the levers one at a time instead of together. After every step it reports cost per task. The team's release checklist now asks for one lever per change and a cost-per-task figure recorded before the next lever goes in.